**Managing a Bundle's Slack attachment as code**

To record in Terraform that a Bundle (an object whose identifier begins with `capp_`) is attached to a place in Slack, a configuration declares one resource per attachment. A single declaration pairs exactly one Bundle with exactly one target, and that target is either a Slack channel or a Slack workspace. According to Anthropic's provider documentation, "More types of target can be added." The resource that does this in the Anthropic Terraform provider is named `anthropic_beta_claude_tag_bundle_target`.